A podcast research agent has a new test meant to catch code that alters conversation history and invalidates Claude's earlier reasoning. It passed on the first run, and a reviewer asks how anyone knows that it is able to fail.

The answer is to break the Claude API's prefix check on purpose. That check fails a thinking block when content before it has changed. Run a session through the agent's own code against a model with preserved thinking, such as `claude-sonnet-5-6`. On every request, send the beta header `thinking-binding-controls-2026-08-01` and this setting:

```json
{"thinking": {"type": "adaptive", "block_binding": {"prefix_mismatch_behavior": "drop_block"}}}
```

`"drop_block"` makes the response list every invalid block instead of stopping at the first. Then introduce a change, for example a `system` prompt on the third request only, and confirm that `input_transformations` lists the thinking blocks that sit after the change.